A receipt scanning app asks Claude to deliver each expense record by calling a tool that the developer defined. The same code also copies the model's written reply into an activity feed, and it assumes that some words always arrive. The developer plans to switch the app's Messages API requests to `claude-opus-5-6`.

That assumption needs to go. When the model answers through a tool, code migrating to Claude Opus 5.6 must handle responses that contain no text. In this app the answer is the tool call carrying the expense record, so the feed logic should accept a response without written text and still process the record.

No starting model is exempt from this step. It applies equally to a move from Claude Opus 5.5, from an earlier Opus model, or from Claude Sonnet 5 or later.